**Troubleshooting: questions about the Teaching AI Fluency badge and quiz on Claude Academy**

**"I reached the end of the course, but I have no completion badge."**
Check whether you have passed the final quiz. In Claude Academy's Teaching AI Fluency course, the badge is added to a learner's account once that learner scores 80% or higher on the final quiz. With a lower score, or with the quiz not yet taken, the condition for the badge has not been met.

**"I passed. Where do I see the badge?"**
The completion badge is in your account, and you can view it there.

**"A colleague wants confirmation that I finished."**
Share the verifiable link to your completion badge. Both viewing the badge and sharing the link become possible once you have passed the final quiz.

**"I keep mixing up the loops."**
Teaching AI Fluency covers two of them alongside how to teach the 4Ds. One is the Delegation-Diligence loop, and the other is the Description-Discernment loop. A pairing such as Delegation with Discernment is not one of the two loop names.

**"I studied only the loops. Is that enough for the quiz?"**
That leaves gaps. Besides the Delegation-Diligence and Description-Discernment loops, the final quiz revisits how to teach the 4Ds as well as the assessment and assignment strategies presented in the course.